**Q: Calling the sessions endpoints over raw HTTP. Is this GA yet, or do I need a beta header? And where does it run?**

It's in beta. The operations on existing Claude Managed Agents sessions, which are retrieve, list, update, archive and delete, fall under the beta header value `managed-agents-2026-04-01`. The Python SDK reflects that status in its namespace, with methods such as `client.beta.sessions.retrieve` and `client.beta.sessions.update`.

Four platforms offer the feature, each with beta status:

- Claude API
- Amazon Bedrock
- Claude Platform on AWS
- Claude Models on Google Cloud (Anthropic managed)